**The Medidata connector in Claude: an overview**

Medidata is a provider of clinical trial solutions to the life sciences industry. Its customers can link Claude to their Medidata platform data through the Medidata connector, an integration that relies on Claude's support for remote connectors. The integration serves two aims: streamlining platform support and optimizing the selection of sites for clinical trials.

Each aim corresponds to one of the connector's two key use cases, Site Ranking and Platform Help. Medidata intends to add further functionality regularly.

*Site Ranking* is used while a protocol or study is being planned. It gives Claude access to three kinds of data:

- aggregated historical operational enrollment data
- population/country data
- standardized site data

The service accepts inputs that describe the planned study, such as its phase and its indication, and orders sites by predicted enrollment rate. That ranking informs the site selection strategy for a planned study or for a disease area of interest, and the user can go on to analyze the predicted sites in more depth with Claude. Only subscribed customers of Medidata's Intelligent Trials/Study Feasibility application can use Site Ranking, and their subscription access must match any queries they make.

*Platform Help* is open to every Medidata platform user. It connects Claude to Medidata's Knowledge Hub, which holds the documentation and FAQs for Medidata's products. A user asks Claude how to use a product on the platform, and can integrate the answer with the internal documents and policies of their own organization.

The two services differ in what they draw on. Site Ranking works from enrollment, population and site data to produce predictions, while Platform Help works from product documentation to answer usage questions.